**Q: I'm sitting on a pile of survey results and usability notes. I figured the Design plugin's research command only reads interview transcripts, so it won't take these, right?**

It will take them. The `/research-synthesis` command in the Design plugin from anthropics/knowledge-work-plugins accepts interview transcripts, survey results or usability test notes:

```
/research-synthesis
```

Upload the material, and the command returns themes, insights and prioritized recommendations. Standalone, with no integrations, you can paste transcripts in yourself. When user feedback tools are connected (the plugin's README names Intercom and Productboard as examples), the command can pull raw data from them instead of relying on pasted transcripts.